Priya maintains integrations at a wealth firm and wants to know whether platform-specific instructions still apply when a helper fails and Claude takes over the query. Under the alts-brief skill in Anthropic's Claude for Financial Advisors plugin, they do. For a read Claude finishes inline, after its `source-extract` subagent dispatch failed or didn't return, the skill tells Claude to list this folder before its first call:

```
${CLAUDE_PLUGIN_ROOT}/providers/
```

If a folder named for that platform is there, Claude reads every file in it and follows it for the whole read, just as the dispatched read would. Where the provider file differs from the skill's own rules on how to word a question, how many calls a conversation takes, or a reply an answer needs, the provider file wins. It never changes which household is read.